**Does the Claude API give distinct errors for forgetting a tool result and for putting text ahead of the results?**

No, the two mistakes produce the same one. When you follow up on a mixed `tool_use` response (a client tool call alongside a server tool call that is still waiting), either slip returns a 400 `invalid_request_error` that includes:

```
`tool_use` ids were found without `tool_result` blocks immediately after
```

Since the message can't tell you which mistake you made, check both. First, confirm that every client `tool_use` block has a `tool_result` whose `tool_use_id` matches its `id`; the waiting server call needs none. Second, confirm that no text or other content precedes the results. The user message should contain `tool_result` blocks only.